**Q: I took the `slch_` value from a Claude Tag API response and put it in the `slack_channel_id` query parameter. Got a 400. What format does it want?**

That query parameter expects Slack's own channel ID, which starts with `C` or `G`. A `slch_` ID is issued by the Claude Tag API (beta, Claude Enterprise only) and starts with the wrong letter. Use the value at `slack.channel_id` instead.

Wherever Slack's own ID is expected, in a query parameter or under `slack` in a request body, you get `400` if the value:

* begins with the wrong letter, as `slch_` and `slws_` IDs do
* contains anything but capital letters and digits after the first letter
* exceeds 32 characters